**A colleague uploaded a project file the same afternoon I added our encryption key to Claude Enterprise. She can't find it in search now. Did I misconfigure something?**

The timing alone can explain this. After an organization adds a customer-managed encryption key (CMEK) on Claude Enterprise, content added on that same day might be missing from search until the next time it's updated. Not every item from that day is necessarily affected, but her file fits the pattern. The key takes effect up to a day after you add it, and chats and project files added or updated after that are indexed under your key, so she can update the file once that window has passed.